Priya, a data analyst, has inherited a folder of scripts that need fixing. A colleague suggested an AI coding agent, but the install commands she found online put her off, and she would rather click through an ordinary app.

The easiest route to Claude Code, Anthropic's coding agent that reads a repo, edits files and runs commands, is Claude Desktop. There are three steps:

1. Download Claude Desktop.
2. Sign in with her plan. Claude Code is included with paid Claude plans.
3. Open the "Code" tab.

Claude Code is built into Claude Desktop, so there is nothing else for Priya to install. A separate terminal installation exists for people who prefer the command line, but she does not need it to use the "Code" tab.